**Q: I like knowing what a plugin exposes before I add it. Which tools does Brightdeck give Claude for building and changing decks?**

Brightdeck's Claude marketplace listing names four tools for creating and updating decks, plus three that go along with them. A tool here is a named action that the plugin makes available in Claude.

Creating and updating:

- `deck_create_presentation`
- `deck_create_presentation_v2`
- `deck_create_blank_presentation`
- `deck_update_presentation`

Accompanying tools:

- `deck_answer_questions`
- `deck_approve_plan`
- `deck_get_task_status`

All of the names start with the `deck_` prefix. Both `deck_create_presentation` and `deck_create_presentation_v2` appear in Brightdeck's tool list as separate entries.